**Assistant messages in a Claude Agent SDK `query()` stream**

Assistant messages carry Claude's replies in the stream that `query()` produces. The TypeScript SDK identifies them by `message.type === "assistant"` and exposes the content at `message.message.content`. The Python SDK represents them with the `AssistantMessage` class, imported from `claude_agent_sdk`, and exposes the content at `message.content`. Each check goes inside the loop over `query()`:

```typescript
if (message.type === "assistant") {
  console.log(message.message.content);
}
```

```python
from claude_agent_sdk import AssistantMessage

if isinstance(message, AssistantMessage):
    print(message.content)
```